Yuki is reviewing a teammate's local listener that feeds text to Claude Code. She asks what stops another computer, or a web page open in the browser, from posting to it.

The example webhook channel (a channel is an MCP server that pushes events into a Claude Code session) handles both. Binding `Bun.serve` to `127.0.0.1` blocks other machines. Web pages on the same machine can still reach the port, so the handler returns 403 when an `Origin` header is present or `Host` isn't `localhost` or `127.0.0.1`, which is what DNS rebinding leaves behind. Non-POST requests get 405.

```ts
Bun.serve({
  port: 8788,
  hostname: '127.0.0.1',
  async fetch(req) {
    const local = /^(localhost|127\.0\.0\.1)(:\d+)?$/i.test(req.headers.get('host') ?? '')
    if (!local || req.headers.has('origin')) return new Response('forbidden', { status: 403 })
    if (req.method !== 'POST') return new Response('POST only', { status: 405 })
    // forward the body with mcp.notification() here
    return new Response('ok')
  },
})
```

Any open port works. Channels are in research preview; Team and Enterprise organizations must explicitly enable them.